# Questions about timing: how soon managed settings act in Claude Desktop

**How often does the running app look for new settings?**
Every 10 minutes by default. The "Configuration re-check interval", `configRecheckIntervalMinutes`, can be set anywhere from 2 to 30 minutes on version 1.46388.1 or later.

**Does a change interrupt users immediately?**
A change that needs a restart begins a countdown, and its length comes from `relaunchEnforcementHours` (since version 1.40609.0). The default, also used when the key is unset, gives users 24 more hours of work. The longest window is 336 hours. A value of `0` removes the grace period and requires the restart at once.

**What do users see when the window ends?**
A restart dialog that blocks the app. The automatic restart follows after 2 minutes in which there is no activity and no task is running.

**Why did the dialog appear with no countdown?**
That can happen when an MDM (device management) profile setting more than app-behavior keys reaches a running app for the first time.

**How soon do retention periods take effect?**
For `chatSessionRetentionDays` and `taskSessionRetentionDays`, which delete idle chats and idle tasks in third-party mode, deletion can start soon after the app gets the period.

**Can a user keep a session by pinning it or opening it?**
A pin offers no protection, and pinned sessions are removed too. Opening the session, or opening a project, does count as use. Older versions of Claude Desktop are the exception and do not treat opening as use.